An online bookstore is choosing how to build a catalog assistant with 150 tools that Claude should find as needed. The team is weighing Managed Agents against direct API calls, hasn't settled on a model, and also wants to run bulk jobs that tag new titles.

On-demand discovery is the job of Claude Platform's tool search tool, which lets Claude search a catalog and load only the relevant definitions. Its availability settles the first choice: it works through the Messages API and is not available in Managed Agents. The assistant therefore sends Messages API requests, with the search tool and the definitions marked `defer_loading: true` in `tools`.

The model decision can wait, since tool search is available on every model. The bulk tagging jobs are covered too, because the tool search tool can be included in Message Batches API requests.